Last quarter, a textile mill's platform engineer built custom container images so that a deployment could send its traffic through the mill's forward proxy. That deployment lets claude.ai query a loom-scheduling MCP server. A newer release is out, and she plans to verify it and keep running the images she already has.

With an MCP tunnel in Claude Enterprise, those images can't carry over. Images built for a forward proxy on a release different from the one being verified must be built again on the verified release.

She takes the chart version and the three `sha256:` digests from the MCP tunnel releases page and checks the Helm chart, `tunnel-gateway` (the proxy image), and `tunnel-client` with cosign 3 or later. She also rebuilds her forward-proxy images on that same release. The release is deployed only if all three artifacts pass.